`APIError` in the Anthropic TypeScript SDK gained three members in version 1.5.0, released on 2026-11-04: `apiMessage`, `errorCode` and `details`. The client in that release also received error classes for HTTP statuses and for API error codes. On the API side, 1.5.0 added error details types and new error type values.